A hotel group's night-audit agent pauses before certain actions, and the duty manager must accept or refuse each one. The front-desk app is written in PHP, a back-office service in Go, and the two teams keep disagreeing about field names.

Claude Managed Agents (beta) takes the manager's answer as a `user.tool_confirmation` event. Its `tool_use_id` holds the ID of the tool call event, and `result` is `"allow"` or `"deny"`. A refusal in the Python SDK looks like this:

```python
client.beta.sessions.events.send(
    session.id,
    events=[
        {
            "type": "user.tool_confirmation",
            "tool_use_id": event.id,
            "result": "deny",
        },
    ],
)
```

Both teams are right about their own SDK. The ID field is `toolUseID` in PHP, `ToolUseID` in Go and C#, and `toolUseId` in Java. In Go and C#, `result` is spelled `Result`.